**Q: I've seen that claude-quickstarts' openshell-policy can widen an agent's network rules during staging. My guess is that file access stays fixed and isn't widened the same way. Is that so?**

Yes. NVIDIA OpenShell fixes filesystem, Landlock and process rules when a sandbox starts, so only network rules change mid-session. The openshell-policy design, which governs sandboxes for Claude Managed Agents sessions, never grows those three kinds of rule. They come from `base.yaml` only. The `grow` step, which decides an agent's proposals in the Discover phase, does not touch them. If a kind of agent needs different filesystem access, the change goes into `base.yaml` and needs a new signature.